Twenty sample projects sit in front of Tomás, an intern in his first week on a video product for Windows. He cannot read them all at once and asks which one to open first and what should come next.

The Video SDK Windows samples guide in the Zoom plugin for Claude recommends a learning path of five steps:

1. VSDK_SkeletonDemo, the minimal code to join a session.
2. VSDK_getRawVideo, for video capture as raw YUV420 frames.
3. VSDK_getRawAudio, for audio capture as raw PCM.
4. VSDK_sendRawVideo, for video injection through a virtual camera.
5. VSDK_sendRawAudio, for audio injection through a virtual microphone.

The path begins with joining a session, moves to taking media out of it, and ends with putting custom media into it. In both the capture pair and the injection pair, video comes before audio.